**Won't updating workspace tags wipe the ones I leave out?**

*I assume `workspaces.update()` in Anthropic's Admin API replaces the whole tag dict, so I've been reading the tags, editing them, and sending everything back. Is there a shorter way?*

It doesn't replace them. Tags you send merge with the ones already on the workspace, and you remove a tag by setting it to `None`. Suppose a workspace has `team` and `cost-center` tags. In the Python SDK (`anthropic>=1.1.0`):

```python
workspace = client.beta.organization.workspaces.update(
    workspace.id, tags={"env": "sandbox", "cost-center": None}
)
print(workspace.tags)  # {'env': 'sandbox', 'team': 'research'}
```

That call adds `env`, drops `cost-center`, and leaves `team` alone even though it wasn't mentioned. The same beta method, `client.beta.organization.workspaces.update()`, also changes a workspace's name or display color.